**Anthropic-managed tiers** are the seat tiers that Anthropic sets up when an agency buys seats in Claude for government, so the organization doesn't need to create any. A seat tier sets model access and spend limits for its users. An organization can't delete an Anthropic-managed tier or change what it allows, and the tier's spend limits aren't shown. Because these tiers don't draw from credits, people on them keep working while the billing account has none.